**Sketch on the Claude marketplace**

Sketch is a listing on the Claude marketplace, found at claude.com/marketplace/plugins/sketch. It connects Claude to Sketch's local MCP server. The listing names four uses for that connection: exploring designs, organizing documents, generating code and exporting assets, followed by "and more". It also describes the server as a way to explore, edit and export designs with Claude, and it offers an "Add to Claude" link.